# Pull request feedback: two sections of an Agent Skill have their strictness swapped

Thanks for the draft `SKILL.md`, the instruction file Claude reads when this Agent Skill becomes relevant. I have one request that touches two sections. Skill instructions come in three degrees of freedom: high (plain text), medium (pseudocode or parameterized scripts) and low (specific scripts with few or no parameters). The level should track how fragile and how variable the task is, and both sections miss.

**Section 1 is too loose.** It currently says "Migrate the database using whatever options seem appropriate." Picture Claude as a robot on a narrow bridge with cliffs on either side: only one way across is safe, so it needs guardrails and exact instructions. Migrations that must run in exact sequence are that bridge. Fragile, error-prone operations, critical consistency and a mandatory order all point to low freedom. Please use:

````markdown
Run exactly this script:

```bash
python scripts/migrate.py --verify --backup
```

Do not modify the command or add additional flags.
````

**Section 2 is too tight.** It hard-codes a single report layout. We have a preferred pattern, some variation is acceptable, and configuration changes the behavior, which is the case for medium freedom. Offer a Python template that Claude may customize:

```python
def generate_report(data, format="markdown", include_charts=True):
    # Process data
    # Generate output in specified format
    # Optionally include visualizations
```

**For the section you plan next.** Code review is the opposite of the bridge: an open field without hazards, where many paths succeed and context determines the best one. Give general direction there and trust Claude to pick the route, which is high freedom.